# Code review: a retry rule for Compliance API server errors

A developer calls the Compliance API from Python through a generic HTTP client and submits this rule:

```python
def should_retry(status, headers, body):
    return status >= 500
```

**Comment 1: deterministic 500s are retried.** When a failure is deterministic, the Compliance API's 500 carries `x-should-retry: false`, and every further attempt fails identically. The Anthropic SDK honors the header automatically. A generic library that retries all 5xx responses has to be told to stop.

**Comment 2: not every 503 is transient.** A 500 without that header is transient, and 502, 503, 504 and 529 are treated the same way: retry with exponential backoff that starts at 1 second and doubles up to 60 seconds. Four kinds of 503 fall outside this rule:

* A small set of local session 503s that depend on an organization's settings or encryption key rather than on load.
* A 503 with `error.details.error_code` of `deletion_not_run` that carries `x-should-retry: false`.
* A 503 with the code `organization_data_location_unknown`.
* A Security posture 503, which can keep recurring for one organization.

The revision sends the coded case to separate handling:

```python
def classify(status, headers, body):
    if headers.get("x-should-retry") == "false":
        return "stop"
    details = body.get("error", {}).get("details") or {}
    if status == 503 and details.get("error_code") == "organization_data_location_unknown":
        return "handle_separately"
    if status in (500, 502, 503, 504, 529):
        return "backoff"
    return "not_a_server_error"
```

The callers for local sessions and Security posture still need their own handling of recurring 503s.

**Comment 3: a failed delete may have happened.** On project and file deletes for the new projects experience, a 503 with no error code means the delete might have run partly or fully. The caller should retry as it would after a timeout, and should not log the outcome as "nothing deleted".